**Which kind of project works in Claude Code**

Someone who wants to use a project from Claude Code can't do it with the classic kind found in Claude Cowork and Claude, because Claude Code doesn't offer classic projects. The kind that functions there is the new version of projects. It is a beta, and Claude Code supports it on the condition that it has been turned on.